Users can be misled into thinking a connector is wired up when it is merely declared in `.mcp.json`. To prevent that, a declaration alone never earns a ✓, and Claude is instructed to reserve that mark for cases where an MCP tool call really succeeded. Configured-but-untested connectors get ⚪ and a single line explaining how to confirm them. This probing rule appears in the `cold-start-interview` skill of the law-student plugin in Anthropic's claude-for-legal repository.